**When root-cause-capa blocks the 8D**

The root-cause-capa skill in Anthropic's Claude for Manufacturing plugin blocks the 8D, the corrective action report with sections D1 to D8, under two conditions and nothing else. The first is that the nonconformance report (NCR) has no cited requirement, meaning `requirement_cited` is null with `requirement_not_locatable` true. The second is that the NCR's `approval_state` is not approved. When either applies, the skill tells Claude to state which condition caused the block and still produce the ranked candidates and the evidence appendix as a draft.